**Error handling depends on a registered callback**

An app can only report an authorization error that reaches it, and in Claude Platform OAuth (beta) that requires a match. If the address in the request isn't among those registered on the app, `auth.claude.com` leaves the browser unredirected and the callback receives nothing. The app has room for up to 10 registered addresses, each free of any fragment, and the request names one of them in `redirect_uri`.